**Decision guide: does the Treblle plugin for Claude fit the task?**

These questions help an engineer decide whether to add the Treblle plugin from the Claude plugin marketplace. Each answer rests on what the plugin's marketplace listing states.

**Are you about to create a new API or endpoint?**
That is the case that the plugin's api-discovery component is written for. It checks Treblle for existing APIs and endpoints before new ones get built. Its description names the moments to use it, including when the user is about to build, add, design or scaffold.

**Do you want to know which APIs your organization has?**
The api-discovery component covers this too. Its second stated purpose is to "discover what APIs an organization already has."

**Does it matter to you who published the plugin?**
The marketplace shows a developer tier on the listing, and for Treblle the tier is Verified. A Verified plugin is one that comes from a developer whose identity has been verified by Anthropic.

**Where does it sit in the marketplace?**
Two categories apply to it: Engineering and APIs.

**Do you need to change data in Treblle?**
The plugin is described as giving read-only access, so making changes falls outside its stated scope. It suits work that involves looking at your Treblle requests, incidents, customers, specifications, governance reports, endpoints and APIs.